# Decision guide: optional settings of the `anthropic_beta_bedrock_memory` data source

`anthropic_beta_bedrock_memory` belongs to the Anthropic Terraform provider, published as `anthropics/anthropic` and in public beta. The object it represents is a memory, meaning a text document located at a path within a memory store. The questions below cover three of its optional settings.

**Do you need an extra beta header value?** If so, list it in `betas`, a List of String whose entries are sent in the `anthropic-beta` header. They add to what is already sent: `managed-agents-2026-04-01` goes out on every request from this data source, along with whatever the provider's own `betas` contains. If those cover your needs, leave the argument out.

**Do you need the memory's text?** The `view` argument decides whether a `memory` or `memory_version` in the response carries its `content`, and it accepts "basic" or "full". Retrieve operations default to `full`, while list, create and update operations default to `basic`. Choosing `full` for a list operation limits each page to at most 20 items.

**How deep should a listing reach?** Inside the nested `find_one_by` attribute, the Number field `depth` sets how far to list below `path_prefix`, the field that restricts results to paths with a given beginning. Keep the default of `0` to list all memories under the prefix. Pass `1` to see direct children only, in which case deeper memories are collected into `memory_prefix` items.